A migration checklist needs one line for effort and one for display when the new model cannot stop thinking. Setting `output_config.effort` to `low` at the start limits the cost and latency that constant thinking can add. Setting the display value to show progress updates (Claude's notes between tool calls) keeps the longer ones visible; otherwise any update beyond a sentence or two comes back as a `thinking` block with nothing in it. On the Claude API, both lines apply to a move to Claude Sonnet 5.6.